**Q: We finished setting up federation for the Claude API last week, yet the service apparently still authenticates with its old key. What did we overlook?**

Look for `ANTHROPIC_API_KEY` or `ANTHROPIC_AUTH_TOKEN` in the service's environment. Either one ranks second in the Anthropic SDK's credential order, ahead of the Workload Identity Federation (WIF) variables in fourth place, and overrides federation entirely. Remove them as part of the migration:

```bash
unset ANTHROPIC_API_KEY
unset ANTHROPIC_AUTH_TOKEN
```

Resist the shortcut of assigning an empty value. A variable set to an empty string can still occupy its slot in the precedence chain, so blanking is not a dependable way to disable it. Check the client constructor as well, because a key passed there overrides everything else.